**Decision guide: choosing an access level for the Softr connector**

Connecting Claude to Softr, an AI app builder, involves picking one of three access levels: read-only, edit, or full access. The choice is made per workspace, at the time of connecting. Whichever level is selected, every action taken through the connector runs with the user's own permissions.

Three questions help frame the choice.

**Will Claude look at data or change it?** The connector's day-to-day data work covers both. Claude can search, filter and aggregate records, and it can also create or update records in bulk. A user who only wants totals and lookups has a different need from one who wants many records rewritten at once.

**Will Claude add or remove structure?** Among the database and record tools are `create_database`, `create_table`, `create_field`, `create_record` and `create_records`, which add material, and `aggregate_data`. The set also has deletion tools: `delete_database`, `delete_table`, `delete_field`, `delete_record` and `delete_records`. These reach from a single record up to a whole database, a range worth weighing when a workspace holds data that a team depends on.

**Will the work go live?** Through the connector, Claude can preview what it has built, and it can publish that work live when the user asks it to.

Because the level is set workspace by workspace, someone with two Softr workspaces can answer these questions separately for each, for instance choosing read-only for one and full access for the other.